A single question may need several rounds of tool use, so a Ruby Model Context Protocol (MCP) chatbot client keeps going until Claude gives an answer that contains no tool call. A cap of 10 rounds, set by the constant `MAX_TOOL_TURNS`, stops it from continuing beyond that. Every round handles all the tools Claude requested, bundles their results into a single message, and sends a new request that again includes the tool definitions. The MCP client tutorial for Ruby implements this in its `process_query` method.